**Quick one: which Claude SDKs rewrite the schema generated from my type, and which refuse to?**

Among TypeScript, C#, Go, PHP and Java, only Java refuses. This concerns structured outputs, where Claude's response is JSON that follows a schema you send.

| SDK | How the type is supplied | Schema handling |
|---|---|---|
| TypeScript | `zodOutputFormat()` | Transformed |
| C# | `Create<T>()` | Transformed |
| Go | Struct as schema (beta) | Transformed |
| PHP | `StructuredOutputModel` class | Transformed |
| Java | `outputConfig()` | Not transformed |

The Claude Java SDK derives a JSON schema from your class and checks it during local validation. Constraints that the Claude API does not support are rejected at that step, so in Java you remove them from the class yourself. The Go row covers the beta struct feature, which runs through `client.Beta.Messages.New`.